**Q: How do I redact one version of a memory? Anthropic SDK, Python. Is it a DELETE?**

It is a POST. The Anthropic Python SDK offers the beta method `client.beta.memory_stores.memory_versions.redact(memory_version_id, *, memory_store_id)`, which calls POST /v1/memory_stores/{memory_store_id}/memory_versions/{memory_version_id}/redact. The first argument is the ID of the memory version, and the ID of its memory store follows as a keyword-only argument. The method takes nothing else. It returns a `BetaManagedAgentsMemoryVersion`, the same type that `retrieve` on `memory_versions` returns.

```python
# client is your Anthropic Python SDK client
version = client.beta.memory_stores.memory_versions.redact(
    memory_version_id,
    memory_store_id=memory_store_id,
)
```